**Audit walkthrough: reconciling the WideSearch cost-concentration chart to its billing total**

Anthropic's guide to cost and intelligence on the Claude Platform includes a cost-concentration chart built from WideSearch. That benchmark, introduced by Wong et al. in "WideSearch: Benchmarking Agentic Broad Info-Seeking" (arXiv:2508.07999, 2025), sets broad web-research tasks and grades the many-row table that comes back on how complete and how accurate it is. An auditor tracing the chart's dollars would proceed in four steps.

**Step 1. Identify the run.** Two WideSearch runs exist. The larger one, on August 1 to 2, 2026, had 200 problems and 3 runs per configuration. The chart does not come from it. Its data is a separate run of 20 problems on August 3 to 4, 2026.

**Step 2. Count the expected runs.** Each of the 20 problems was run 3 times, which gives 60 runs.

**Step 3. Count the plotted runs.** The chart covers 59. The sixtieth has no cost recorded with its result, so Anthropic left it out.

**Step 4. Reconcile the money.** Costs for this chart come from per-request billing records.

| Item | USD |
| --- | --- |
| Billed for all 60 runs | $432.31 |
| Billed for the excluded run | $10.91 |
| Remainder for the 59 included runs | $421.40 |

The excluded run is about 2.5% of the total. It also cost more than the mean of about $7.21 across all 60 runs, which matters to anyone who derives an average from the chart.

**Finding.** A citation of the chart should give 20 problems, 59 of 60 runs and the August 3 to 4, 2026, dates. Attaching the 200-problem count to it would be an error.